**Prerequisites for an `anthropicGoogleCloud` upstream**

The `anthropicGoogleCloud` provider connects a Claude apps gateway to Claude Models on Google Cloud (Anthropic managed), the Anthropic-operated Claude API reached through your Google Cloud project. Three things come before you add this upstream (an inference destination) to `gateway.yaml`:

1. Upgrade your gateway replicas to Claude Code v2.1.307 or later.
2. Set up the service in a Google Cloud project.
3. Grant `roles/claude.user` on that project to the identity that the gateway's Google credentials resolve to.